**`status.draining` in `anthropic_beta_external_storage`**

`status.draining` is one of four nested status schemas in the Anthropic Terraform provider's `anthropic_beta_external_storage` data source, which describes a bucket in an organization's own cloud account used for Anthropic inference data. The other three are `active`, `available` and `pending_configuration`. Only `draining` has the read-only Boolean `removal_started`, and it has that attribute in addition to `healthy` and `last_checked_at`.

```
status.draining.healthy           (Boolean)
status.draining.last_checked_at   (String)
status.draining.removal_started   (Boolean)
```